A member of an organization can set a billing detail, remove one, or accept or decline a change that Anthropic proposed. The Claude API's compliance activity feed (GET `/v1/compliance/activities`) records that such a change happened but leaves the value out, so the new value cannot be read from the event. What the member did is given in `action` as `set`, `removed`, `proposal_accepted` or `proposal_declined`, with `unspecified` as a fifth possible value. These events have the type `billing_detail_updated`.